"Up to double today's cost" and "No cost limit" are the looser cost settings in `/claude-api latency-optimize`, the workflow for cutting wait time in a Claude application. With the first, total cost per task stays within twice the current figure. With the second, latency is the priority, whatever each task costs. Both relax the default, "No extra cost", which allows no rise above today's total.